**Q: What does the Claude Security GitHub Action do differently when `branch_scan` is on?**

With `branch_scan` set to `true` in the probe file, `.git/claude-security-probe.json`, the Claude Security plugin's ci-review skill goes straight to a branch scan. It follows the plugin's scan-codebase recipe over the whole repository, unscoped, and sets `focus` by the recipe's size gauge.

After the recipe's redactor has finished, and provided a report was rendered, the skill writes the completion mark, a file named `CLAUDE-SECURITY-COMPLETE` in the report directory. It closes with a few sentences covering what was scanned, how many findings there were and the stamped verification status, and it offers nothing further.